Testing an LLM's classification output means first pulling the specific output of interest out of the model's response. In the Promptfoo evaluation that accompanies the classification guide in Anthropic's claude-cookbooks repository, a Python function performs this extraction, and it is called a transform function. It is defined in the evaluation's configuration file, `promptfooconfig.yaml`, under `defaultTest`.